**Q: Doesn't Server-Sent Events resume from where it left off? After a network blip, my dashboard for Claude Managed Agents (beta) is missing a chunk of agent output even though it reconnected within seconds.**

Not on this stream. `GET /v1/sessions/{id}/events/stream`, the SSE endpoint for a Managed Agents session, has no replay. A new connection delivers only the events emitted after it opens, so anything the session produced while you were disconnected is lost from the stream, however short the gap was. An httpx read timeout causes the same hole as a network blip. To fill in the missing output, read the session's paginated event history at `GET /v1/sessions/{id}/events` each time you reconnect and merge it with the new stream.